**Questions about Claude Tag's mid-task messages in Slack**

*A disconnect message was in my thread and now it's gone. Did I miss something?*
No. A disconnect message means the machine running the session stopped partway through a turn. When that machine comes back, Claude deletes the message, and no action is needed from you.

*Will a routine, or a channel Claude only watches, show a disconnect message?*
Neither will. Claude posts one only in a thread where you're working with it, and that includes a direct-message thread.

*When should I mention Claude after a disconnect?*
If the message names a wait, let it pass, and mention `@Claude` in the same thread only if Claude hasn't posted by then. If the message asks for a mention, send one. Claude reruns the interrupted step. Check the files and drafts from before the disconnect, and have Claude redo anything missing.

*What caused "Something went wrong and I couldn't finish this turn. Mention me to retry."?*
The cause varies, because this message covers any mid-task error that matched none of the more specific messages. Mention Claude in that thread and it resumes where it stopped. Should the message come back on every retry, give feedback from the same thread.

*Is "Something went wrong starting a session. Try again in a moment." the same error?*
It isn't: here the session never started. The retry doesn't change, so mention Claude in the same thread.

*And "The API rejected the request as invalid, so I couldn't finish this turn. Mention me to retry."?*
That one behaves like the catch-all message and gets the same treatment.